**Q: Can I get the Claude API to auto-summarize my agent's conversation at 20K tokens? And do I have to call something when it's time?**

You don't call anything, but 20K is too low. The Claude API's `compact_20260112` context edit (beta `compact-2026-01-12`) performs compaction, which replaces the earlier conversation with a summary. It triggers automatically when the context reaches a token threshold, and the minimum threshold is 50K tokens. You set the threshold as an `input_tokens` trigger on the edit. This Python edit entry uses a value above the minimum:

```python
{
    "type": "compact_20260112",
    "trigger": {"type": "input_tokens", "value": 180_000},
}
```

The entry goes in the `edits` list of `context_management`.